`/v1/messages` with the `memory` tool is the only applicable endpoint for the data handling status of Claude's memory tool, the client-side tool that keeps files across conversations. `/v1/messages` is the Messages API endpoint. Two statuses are scoped to it: zero data retention is eligible, with restrictions for Covered Models, and HIPAA is eligible. Claude Platform lists no second endpoint as applicable for this tool.